A risk analyst at a commercial lender wants an AI model for work that is more involved than answering routine queries, and she cares about efficiency as well as the quality of the results. In Anthropic's financial services guide to building autonomous AI agents, the Claude models positioned for that combination are Claude Sonnet models. The guide says they balance strong performance with efficiency, which makes them ideal for complex tasks. Its two examples are financial analysis and risk assessment, the second being the analyst's own field. The description applies to Sonnet models generally and names no specific version. For comparison, the same guide positions Haiku models for high-volume, cost-sensitive applications and Opus models for the most demanding applications that require deep reasoning.